A plugin skill in Claude Cowork, such as `/journal-entry` from the Finance plugin, is a starting point. Users can customize it with their own practices and expertise, or save the work they have completed as a skill of their own. One prompt covers both options:

```
Make what we've done in this task so far into a skill, or edit the /journal-entry skill with my feedback.
```

After a few minutes of conversation, the skill runs with the user's standards from then on.